The `zoom-meeting-sdk-windows` skill in the partner-built Zoom plugin for Claude lists five prerequisites for working with the Zoom Meeting SDK for Windows. They are a Zoom app with Meeting SDK credentials (a Client ID and Secret), Visual Studio 2019/2022 or later, Windows 10 or later, a C++ development environment, and vcpkg for dependency management. For help with authentication, it refers readers to the `zoom-oauth` skill, which covers JWT token generation.